The first content block that Claude Opus 5.6 returns may hold thinking instead of the answer. Code that assumes the answer is in the first position can therefore read the wrong block. After a Python call to `client.messages.create` with `model="claude-opus-5-6"`, stored as `response`, loop over `response.content` and select blocks by type, so that any leading `thinking` blocks are skipped:

```python
for block in response.content:
    if block.type == "text":
        print(block.text)
```